**Q: I wrote a small wrapper around a weather web API and was going to run it as a local MCP server. Is there any downside?**

Yes. A Model Context Protocol (MCP) server that runs locally is an ordinary process under your user account, with the file, environment and network access that implies. That exposure is justified when the server needs something from the machine itself: reading your working tree, driving a locally installed tool, or reaching hardware. A server whose whole job is calling a service on the internet gets no benefit from living on your laptop, yet you still take on every local-server risk, such as a compromised dependency. Before any local install, ask what the server needs from your computer. For an API wrapper, the answer is nothing.